**Claude's thinking mentions a short reference for each background call. Could I use it as a lookup key, or to check that a result is authentic?**

Neither use is sound. With async tools on the Claude API, the text that the API adds to tool results gives every async call a short reference, and it's meant for Claude alone. It is different from the call's `id`, and your application doesn't send it or parse it. To attach a late result to an earlier call, put that call's `id` in `tool_use_id`.

The reference is also no secret. It can turn up in Claude's responses or thinking, where anyone who reads them, your end users included, can see it. Its presence doesn't prove that a result is real.